Five read-only analysis agents divide up the audit of a social-media presence in the Antwork plugin for Claude, with one audit dimension assigned to each. Voice Consistency goes to `antwork-voice-analyst`, Performance to `antwork-performance`, Platform Coverage & Growth to `antwork-growth`, Content Quality to `antwork-content`, and Cadence & Timing to `antwork-cadence`.